**Opus 4.8 is a big model, so I assumed it knows more recent stuff than little Haiku. True?**

No. Claude Haiku 5.5 has the later cutoff, and so does every other model in the current lineup. The figure to compare is the reliable knowledge cutoff, the date through which a model's knowledge is most extensive and reliable.

- Claude Opus 4.8: January 2026
- Claude Haiku 5.5: June 2026
- Claude Fable 5.2: June 2026
- Claude Sonnet 5.6: October 2026
- Claude Opus 5.6: October 2026

For Claude Opus 4.8, the training data cutoff is January 2026 as well, so its two dates match. Claude Haiku 5.5 reaches five months further, and Claude Opus 5.6 and Claude Sonnet 5.6 reach nine months further.